# Troubleshooting: Claude Code doesn't follow Enterprise Admin Console settings

**Symptom.** In a Claude Desktop third-party (3P) organization, settings saved in the Enterprise Admin Console have no effect, or only partial effect, in a developer's Claude Code terminal or VS Code extension.

**Check the sign-in.** Console settings apply only while the developer is signed in to your organization from Claude Code. No sign-in, or a sign-in with other credentials, means nothing is applied. The console can't force this step. A small managed settings file on the computer can, but it also stops Claude Desktop from working there.

**Look for Claude Code managed settings on the computer.** If any exist and they don't name your organization, Claude Code ignores the console completely. One leftover entry, such as a proxy variable, is enough. Look for:

- a `managed-settings.json` file
- an MDM profile on macOS
- a registry policy on Windows

Two things can be ruled out as the cause. The configuration profile that you deploy for Claude Desktop doesn't count, and neither does a registry policy under `HKCU`. Signing in replaces an `HKCU` policy's settings, apart from its retention period (`cleanupPeriodDays`).

**Check the version.** Developers need Claude Code 2.1.336 or later and the same version of the VS Code extension. Older versions ignore the console or follow only part of it. In-app Google, Workforce Identity, and Entra ID sign-in need a later version still, and you should prepare in-app sign-in before developers update.

**Check the release channel.** The `stable` channel is about a week behind `latest`. It is what Homebrew's `claude-code` cask uses, as do the apt, dnf, and apk install commands in Claude Code's docs. Those developers should switch to `latest` unless `stable` has reached the version you need.